A vending-machine operator's assistant could reorder stock and change prices through tools. For a read-only "explain what happened today" screen, the developer pasted "please take no actions" into the prompt and hoped it would hold.

The Messages API gained a parameter-level answer on February 27, 2025. The `tool_choice` parameter received a new `none` option, which prevents Claude from calling any tools. Setting `tool_choice` to `none` on the requests behind that screen replaced the plea in the prompt.

The day's history also contained earlier `tool_use` blocks (Claude's tool calls) and `tool_result` blocks (what the tools returned). The same February 27 update covered that case: a request that included those blocks was no longer required to provide any `tools`. The developer could therefore send the history for the explanation without attaching the reorder and pricing tool definitions.